Filtering, sorting, paging, joins, grouping and aggregation can all be dynamic and driven by JSON over `IQueryable` and EF Core (Entity Framework Core) with one .NET library, according to the description of the Claude skill `dynamicwhere`. The library credited with these six capabilities is DynamicWhere.ex, and the skill is its API reference within the marketplace plugin that bears the library's name.